On first use, the Commercial Legal plugin in the Claude marketplace learns how the user's commercial contracts practice works by interviewing the user. The result is written down as the team practice profile. The component that conducts this interview and writes the profile is named cold-start-interview, and its listing directs users to run it when they first use the plugin.